The Claude SMB Tour, Anthropic's run of free half-day workshops for small business owners, drew many attendees who already used Claude chat every day but had not tried Claude Cowork, skills, or connectors, according to Lina Ochman, Anthropic's Head of U.S. SMB. Writing on September 10, 2026, Ochman added that other attendees said features arrive faster than they can track, and that any training they write for their team goes stale almost immediately.